A cautious operations lead has playbooks ready and wonders what to switch on first, since he doesn't want untested diagnoses appearing in live incident threads or triggering pages.

Phase 4 of Anthropic's On-Call Kit, Install, is shown in the kit's fictional web-shop example as a staged rollout in which routines are pasted in order. The handoff routine went first, set for Monday 9am ET. Next came alert-watch, pointed at `#payments-alerts` in shadow mode, posting to a separate review channel, `#oncall-claude-review`, for two weeks. The paging routine was held back until after the shadow period.

Status reporting needed no scheduled routine at that point. By the kit's default it stays on-demand, meaning that anyone asks in the channel. The fictional team added the weather routine for status later, in its second month.